**Q: How long does Claude Enterprise keep our conversations? Someone told me it's a fixed 30 days.**

It isn't fixed. Claude Enterprise has Custom Data Retention Controls, which let administrators choose the retention window. Thirty days is the short end of the range, and the long end is indefinite, meaning no set end date. Conversations are then retained according to the policy that your organization picks. The setting is worth revisiting after launch too: as usage grows, retention policies are among the governance items to review, together with audit log cadences and project visibility defaults.